**Token counting covers more than the text you wrote**

Token counting on the Claude API accepts requests with async tools and applies the same rules as a Messages request. Async tools let you answer a slow call with `status: "running"` and send the outcome later. The count includes three items that come from the feature:

1. The wait tool.
2. The text that the API adds to results.
3. Any call that Claude still receives after a compaction summary.